An organization that does not want to hand out its Azure AI Foundry resource key can have Claude Office add-in users authenticate individually through Entra. Each user must hold the **Cognitive Services User** role on the resource, and the organization's own Entra app, identified by `graph_client_id`, must carry the `user_impersonation` permission for Azure Cognitive Services. The remaining settings are `azure_resource_name`, `entra_sso=1`, `gateway_auth_source=entra` and `entra_scope=https://cognitiveservices.azure.com/.default`. The `claude-for-msft-365-install` setup wizard presents this as the keyless alternative on its Foundry path.